# Checklist: retiring an EFS customer-owned bucket on Amazon S3

Enterprise Frontier Safeguards (EFS) is in beta on Claude Platform. A workspace that uses customer-owned storage sends Sealed Safety Data to your bucket, which the Claude Console lists under **Storage destinations** on the Data retention page. Use this list whether you are moving to a new S3 bucket or stopping altogether.

**Before touching the workspace's setting**

- Respond to the workspace's open Safety Cases, then wait for them to close. Changing or removing the bucket earlier means Anthropic might never read your response file.

**While the old bucket shows Draining**

**Draining** marks a bucket that a workspace once used and none uses now.

- Keep five things in place: the bucket, its versioning, its lifecycle rules, its KMS key, and its IAM roles.
- Don't wait for the status to clear. Only two actions end it: deleting the storage destination, or selecting the bucket for a workspace again.
- If the delete isn't possible, speak with your Anthropic account team before removing Anthropic's access.
- On Claude Platform on AWS, expect **Draining** to stay. A destination that a workspace has used can't be deleted there, so plan on keeping the bucket and the access.

**Before removing the bucket or Anthropic's access**

- Confirm that everything in the bucket is past the retention period.
- Confirm that the bucket no longer appears under **Storage destinations**. Both conditions must hold.
- Expect some objects to remain in the bucket even then.

**If the bucket was already deleted**

- Don't reuse its name while its storage destination is still listed. Set up a new bucket under a new name.